# Porting guide: calling a custom tool from Python or TypeScript in the Claude Agent SDK

Both languages follow one sequence: pass an in-process MCP server holding the custom tool to `query`, then read the messages that come back. The spelling differs. In the code below, `converter_server` and `converterServer` are such servers, each containing a `convert_units` tool, and `prompt` is the user's text.

Python collects its settings in a `ClaudeAgentOptions` object with snake_case names and passes keyword arguments:

```python
options = ClaudeAgentOptions(
    mcp_servers={"converter": converter_server},
    allowed_tools=["mcp__converter__convert_units"],
)
async for message in query(prompt=prompt, options=options):
    ...
```

TypeScript passes one object, with camelCase names nested under `options`:

```typescript
for await (const message of query({
  prompt,
  options: {
    mcpServers: { converter: converterServer },
    allowedTools: ["mcp__converter__convert_units"]
  }
})) {
  // ...
}
```

Inside the loop, Python identifies messages by class, using `AssistantMessage`, `ToolUseBlock` and `ResultMessage` imported from `claude_agent_sdk`. TypeScript compares `type` strings.

| Goal | Python | TypeScript |
| :- | :- | :- |
| Find an assistant message | `isinstance(message, AssistantMessage)` | `message.type === "assistant"` |
| Loop over its blocks | `message.content` | `message.message.content` |
| Find a tool call | `isinstance(block, ToolUseBlock)` | `block.type === "tool_use"` |
| Read the call | `block.name`, `block.input` | `block.name`, `block.input` |
| Detect success | `isinstance(message, ResultMessage) and message.subtype == "success"` | `message.type === "result" && message.subtype === "success"` |
| Read the final answer | `message.result` | `message.result` |

The second row needs attention when translating code, because the TypeScript blocks sit one level deeper, under `message.message.content`, while Python reads `message.content` directly.